A computer running Windows 10 or higher, or a Mac running macOS 11 (Big Sur) or higher, meets the operating system requirement for using Claude as an installed application. Students with a university-sponsored Claude for Education account get that application, Claude for Desktop, from the Claude downloads page, where the installation instructions are provided. Windows users then open it through the Start menu, while Mac users find it in the Applications folder.